A codebase using React, Vue or Angular signals the frontend-design skill (plugin: frontend-design). Feature planning signals feature-dev (plugin: feature-dev), automation rules signal writing-rules (plugin: hookify), Git commits signal commit (plugin: commit-commands), and building plugins signals skill-development (plugin: plugin-dev). These five pairings of signal and official Claude Code skill form the quick reference in the skills reference file of claude-automation-recommender, the skill provided by the claude-code-setup plugin.